The PHI question in the Verification Portal can give a linked organization a way into Enterprise Frontier Safeguards (EFS, beta, Claude Platform) when it doesn't process protected health information yet has no access. Click **Change** at the end of the portal's **Enterprise Frontier Safeguards** page and answer it. Ask your account team if **Change** or the question isn't there. With a Business Associate Agreement (BAA) and Legacy Zero Data Retention (ZDR), don't answer **No** for your current organization, which might already hold PHI.